**I wrote a helper that stamps `eager_input_streaming: true` onto every tool in every Claude API request. Any reason not to?**

Yes, there are three cases where it should be left off. The flag turns off the buffering of a tool's input on a stream, and it's meant for user-defined tools in streamed requests.

First, non-streaming requests ignore it, so don't set it there. Second, it isn't a valid field on server tools such as `web_search`, `code_execution` or `mcp_toolset`, so your helper must skip those. Third, skip it when the client has no way to handle invalid JSON, since removing the buffering also changes the validation guarantee on the input.

Narrow the helper so it touches only your own tools, only on streamed requests, and only for clients that can deal with malformed input.